**Q: If Claude for M365 refuses our malformed collector URL, the traces just fall back to Anthropic's collector, right?**

They don't. Once the Claude for M365 add-in (Excel, PowerPoint, Word, Outlook) has loaded a refused `otlp_endpoint` address, it sends no traces or logs at all, neither to your OpenTelemetry collector nor to Anthropic. It also does not send the headers you configured in `otlp_headers`. This lasts until a corrected address takes effect.

The metrics and usage events that the add-in sends to Anthropic are not affected. They report that an address was refused, and they do not include the address itself.